# Worked example: an evaluation file for an MCP server

Once an MCP (Model Context Protocol) server has been implemented, the mcp-builder skill in Anthropic's anthropics/skills repository moves Claude to Phase 4, Create Evaluations. The aim is to find out whether LLMs can use the server effectively to answer realistic, complex questions.

The work proceeds in four steps:

1. **Tool inspection.** Claude lists the available tools and learns what each can do.
2. **Content exploration.** It looks through the available data with read-only operations.
3. **Question generation.** It writes 10 complex, realistic questions.
4. **Answer verification.** It solves every question itself to confirm the answer.

The result is saved as XML. This is the skill's own sample:

```xml
<evaluation>
  <qa_pair>
    <question>Find discussions about AI model launches with animal codenames. One model needed a specific safety designation that uses the format ASL-X. What number X was being determined for the model named after a spotted wild cat?</question>
    <answer>3</answer>
  </qa_pair>
<!-- More qa_pairs... -->
</evaluation>
```

The root element is `evaluation`. Each `qa_pair` inside it holds one `question` and one `answer`.

Every question has to meet six requirements, and some of them are visible in the sample. The answer `3` is single and clear, so it can be checked by string comparison, which is what the skill means by verifiable. The question only asks the model to find information, which fits the read-only rule of non-destructive operations, and it refers to no other question, so it is independent. The remaining three requirements are that a question be complex (it needs multiple tool calls and deep exploration), realistic (it rests on real use cases that humans would care about) and stable (its answer will not change over time).